**Customer notes: Behavox and Altana on Claude with Claude Code**

*Background.* Premium seats for the Claude Enterprise and Team plans were announced by Anthropic on August 20, 2025. The upgrade includes more usage plus Claude Code, so the Claude app and Anthropic's coding agent sit in one subscription. Anthropic illustrated the pairing with developers who research an unfamiliar framework or evaluate architectural trade-offs in a chat with Claude, and who then move to Claude Code in the terminal to write production-ready code or build the architecture they chose. Two customers were quoted in the announcement.

*Behavox.* This compliance and security company was named as an early customer. The speaker was Artem Pikulin, Senior Manager of Machine Learning Operations:

> "Since bundling Claude for Enterprise with Claude Code, we've rolled it out to hundreds of developers, and it has quickly become our go-to pair programmer."

Pikulin continued: "Its coding assistance consistently outperforms other agents, delivering superior results and value every day."

*Altana.* Altana is described as the AI-powered Product Network connecting the global supply chain. Its Co-founder and Chief Science Officer, Peter Swartz, said:

> "Claude Code and Claude have accelerated Altana's development velocity by 2-10x, transforming how we build sophisticated AI/ML systems that facilitate multi-party collaboration on large-scale knowledge graphs of global supply chains."

Swartz said that, as a result, Altana was taking on significantly more ambitious projects. The 2-10x figure is Swartz's claim about Altana, and the comparison with other agents is Pikulin's.